# Troubleshooting: no `SessionStart` or `SessionEnd` hook in the Python Agent SDK

**Situation.** A Python application built on the Claude Agent SDK needs a callback at the beginning or end of a session, and the developer reaches for `SessionStart` or `SessionEnd`.

**Cause.** Hooks are callbacks tied to agent events, and the Python SDK supports ten events: `PreToolUse`, `PostToolUse`, `PostToolUseFailure`, `UserPromptSubmit`, `Stop`, `SubagentStart`, `SubagentStop`, `PreCompact`, `PermissionRequest` and `Notification`. The TypeScript SDK has those ten and all the rest. The session events fall in the TypeScript-only group: `SessionStart` (session initialization, used to start logging and telemetry), `SessionEnd` (session termination, used to clean up temporary resources) and `Setup` (session setup or maintenance, used to run initialization tasks).

**Option 1: check whether `Stop` meets the need.** `Stop` fires when agent execution stops, and saving session state before exit is a typical use. Its trigger differs from session termination. Registration follows the usual Python pattern of `ClaudeAgentOptions`, `HookMatcher` and `ClaudeSDKClient`:

```python
async def on_stop(input_data, tool_use_id, context):
    print("stopped", input_data["session_id"])
    return {}

options = ClaudeAgentOptions(
    hooks={"Stop": [HookMatcher(hooks=[on_stop])]}
)

async with ClaudeSDKClient(options=options) as client:
    await client.query("Your prompt")
    async for message in client.receive_response():
        print(message)
```

A tool hook has the same shape with a pattern added, as in `{"PreToolUse": [HookMatcher(matcher="Bash", hooks=[my_callback])]}`, where `my_callback` is another function with the same three arguments.

**Option 2: use the TypeScript SDK.** Besides the session events, it adds two events for other ways that a turn ends. `StopFailure` fires when an API error ends the turn instead of a normal stop, which suits failure logs and alerts. `Interrupt` fires when an interrupt ends the main conversation's turn, which suits recording the interrupt's source and reason.